**`Sessions.Threads` in Go and its Python and TypeScript counterpart**

`Sessions.Threads` is the Go resource for session threads in Claude Managed Agents (beta), matching `sessions.threads` in Python and TypeScript. Threads can be listed, retrieved and archived, but there is no delete method. A nested events resource lists or streams a thread's events.

```
client.Beta.Sessions.Threads.List / Get / Archive
client.Beta.Sessions.Threads.Events.List / StreamEvents

client.beta.sessions.threads.list / retrieve / archive
client.beta.sessions.threads.events.list / stream
```